**Q: I'm new to skills. Can you show me a small, complete verification skill for Claude Code and say what it does?**

Delba de Oliveira's July 22, 2026 article gives `verify-log-hygiene`, meant for diffs that touch error handling or logging:

```
# .claude/skills/verify-log-hygiene/SKILL.md
---
name: verify-log-hygiene
description: Check that error logs include the request ID and never
  include the request body. Use when the diff touches error handling
  or logging.
allowed-tools: [Read, Edit, Grep]
---
Read the error-handling paths in the current diff.

For each log call on an error path, confirm it includes the request ID
and does not pass the request body, headers, or any user-supplied payload.

Report each violation with file:line, then fix it: add the request ID
where it's missing and strip the payload from the log call.
```

With Read, Edit and Grep allowed, Claude is told to inspect each error-path log call, report every violation by file:line, and then fix it.